**One bad actor signed up for our app, which runs on Claude. Is our whole customer base about to lose access because of them?**

Not through an action on that customer's user profile. On Claude Platform you create a user profile for each end customer, and Anthropic can restrict or ban an individual profile. Either measure is called an enforcement action.

For as long as the action is open, Anthropic can refuse inference requests that carry that user profile's ID. It might refuse some of them or all of them. Requests from your other end customers aren't affected by the action, so the impact stays with the traffic that carries the restricted or banned profile's ID.